A backend developer must connect an agent to an inventory system and a ticketing system. His first instinct is to wrap every endpoint of both APIs and hand the whole set over.

Anthropic's forward deployed engineering (FDE) team approaches this differently. Deciding how each tool connects to company systems means, in practice, designing the MCP servers, which link the agent to those systems. The team's December 7, 2026 playbook, "How Anthropic's engineers turn ideas into AI agents," gives the method: list the reads and writes each step needs, group them into servers (usually one per source system), and design tools around the agent's tasks rather than mirroring every API endpoint.

For this developer, the usual pattern would mean one server for inventory and one for ticketing. "Writing effective tools for agents" goes deeper on tool design.